**Q: I maintain an internal tool that's stuck on version 0.44.0 of the Anthropic Python SDK, and a teammate wants to use citations with the Claude API. Is our version new enough?**

No, you are one release short. The Anthropic Python SDK added support for citations in version 0.45.0, which was released on 2025-01-23, two days after 0.44.0 (2025-01-21). Version 0.44.0 added a `request_id` getter for streaming and nothing for citations. Upgrade the tool to 0.45.0 or a later release before your teammate starts. Version 0.45.0 also added client support for the results endpoint, so that change comes along with the upgrade.